**Q: What's the difference between "URL source blocks" and the "Files API" on the Claude Platform? Both sound like pointing at a file instead of pasting it in.**

Both let a request reference content, but they started from different places. URL source blocks, added to the Messages API on February 27, 2025, covered images and PDFs: you referenced them directly through a URL instead of having to base64-encode them.

The Files API launched in beta on May 22, 2025. With it you uploaded files first and then referenced them, in the Messages API and in the code execution tool.

In practice, a PDF brochure that already had a URL suited a URL source block. A file you wanted to upload, or to reference in the code execution tool, suited the Files API.